**Four mistaken assumptions about Claude Mythos 5 documentation, corrected**

Claude Mythos 5 (`claude-mythos-5`) is offered for defensive cybersecurity work to organizations verified through Anthropic's verification programs. Developers who are new to it can go looking in the wrong place for the following reasons.

**Assumption 1: a system card titled with Claude Fable 5 is the wrong card.** It is the right one. Claude Fable 5 and Claude Mythos 5 are the same model, and one system card serves both names: https://www.anthropic.com/claude-fable-5-mythos-5-system-card.

**Assumption 2: the system card is the place to look up rates.** Its subjects are the safety evaluations of Claude Fable 5 and Claude Mythos 5 and the decisions about how they are deployed. A reviewer with a safety question opens it, while a reviewer with a cost question goes to the Pricing page.

**Assumption 3: the headline prices are the whole price list.** The figures of $10 for input and $50 for output per million tokens are the base prices of Claude Mythos 5 alone. The complete list for Claude Platform is on the Pricing page, https://platform.claude.com/docs/en/about-claude/pricing.

**Assumption 4: discounts and cache charges must be collected from separate places.** The Pricing page includes both the batch discounts and the prompt caching rates. Checking it matters most for cache reads, whose price depends on the model. Claude Mythos 5 charges 10% of its base input price for a cache read, whereas Claude Mythos 5.2 charges 2.5% of its own.